SuperLawyer, Law&Company's Claude-powered AI legal assistant in South Korea, initially faced scaling challenges as its user numbers surged. The growth required an expansion of its API usage limits. According to Anthropic's case study, Law&Company quickly resolved these issues with support from Anthropic's customer service team, which allowed the company to maintain service reliability.